**Q: A teammate told me the Claude Enterprise Analytics API is the only way to get spending reports for a claude.ai organization. Is that correct?**

It is one of two options. A Claude Enterprise (claude.ai) organization can get usage and cost reports through the Claude Enterprise Analytics API and also through the Usage and Cost Analytics API.

A Claude Console (Claude Platform) organization gets its usage and cost reports through the Usage and Cost Analytics API. That makes the Usage and Cost Analytics API the one that both organization types have in common, which is useful if your finance team wants reports from a Console organization and an Enterprise organization. Keep in mind that the two organization types authenticate with different Admin API keys.